Project tags in Claude Enterprise let an organization report spend by its own codes, such as a charge code or client-matter number. They are on automatically for eligible organizations, but they change nothing until an Owner creates a tag. An organization that wants project tags turned off has to reach out to its account team.